Telling a burst of incoming pull requests apart from a broken merge queue takes two numbers, not one. If depth rises while merges keep flowing at the normal rate, more work has simply arrived; if depth rises while the merge rate drops, the queue has truly stalled. Anthropic's On-Call Kit draws this line in its fictional merge-queue triage example, which reads `mq.depth` and `mq.merges_per_hour` for the last 6h against yesterday. The query names no monitoring vendor and points at the `{{metrics}}` capability placeholder, which the kit's generated `STACK.md` maps to whatever tool the team has connected.